The feature called client-side fallback (beta) lives inside the Claude SDKs and acts when a model refuses. It takes the request exactly as the application first sent it and submits it to the next entry in a list of fallback models that the developer supplied. If that model also declines, it moves one entry further. The process stops at the first model that answers or at the end of the list. An exhausted list raises no error: the caller receives the last refusal as the result.